**The "couldn't be loaded" message after a reload**

The message "This attestation may have a comment that couldn't be loaded." can stay on the Security posture page in claude.ai after a reload. If it does, contact your Anthropic account team. The warning against clearing still holds, because clearing irreversibly deletes any comment on the attestation. To help tell the causes apart, ask another member who can attest whether that member gets the message too.